Organization access applies to everything that moves when a personal Claude account migrates to a Team or Enterprise organization, old conversations included. The organization can reach that content the same way it reaches the rest of its data; its Primary Owner, for example, can export it. Any data retention policy the organization has set also covers the migrated content.